**Returning text and data from the same tool call**

When a search finds users, the sample handler in the mcp-builder Node/TypeScript guide (anthropics/skills repository, MCP TypeScript SDK v1) gives back two forms of the result at once. One is a text representation, placed in the `content` array as an item of type "text". The other is the `output` object built from the API results. That object travels in the field the guide describes as the modern pattern for structured data, `structuredContent`.

```typescript
{ content: [{ type: "text", text: textContent }], structuredContent: output }
```